# Review notes on a team cheat sheet for Claude Code checkpointing

A teammate drafted tips about checkpointing, the Claude Code feature that creates restore points (checkpoints) for files Claude edits. Four tips needed corrections before sharing.

**The tip on how far back files can be restored.** The draft gave no limit. Revised text: every prompt that starts a turn creates a checkpoint, the tracked changes are those made by Claude's file editing tools, and file snapshots are kept for the session's 100 most recent checkpoints.

**The tip on summarizing.** The draft recommended number keys for every action in the `/rewind` menu. A number key on a **Summarize** option summarizes at once with no instructions. Anyone who wants to direct the summary's focus should highlight the option with the arrow keys, type where the row reads **add context (optional)**, and press `Enter`.

**The tip on cleanup.** The draft stopped at this shell command:

```bash
claude purge
```

It deletes a project's transcripts, prompt history, and related state. Pasted images and large pasted text stay until the retention sweep, Claude Code's age-based cleanup, removes them. Faster removal means deleting `~/.claude/paste-cache/` and each session's `images/` folder under Claude Code's temp directory.

**The tip on VS Code.** The draft listed **Rewind session to here** without its conditions. This option in the VS Code extension needs Claude Code v2.1.339 or later with the **New Look** setting on. It swaps the session for a copy ending before the chosen message, leaves code changes intact, and keeps the original readable under **Archived sessions**.